When calling `ant beta:sessions:events send`, you tell the `ant` CLI which Claude Managed Agents session to address and what event to deliver. `--session-id` receives the `id` that `ant beta:sessions create` returned. `--event` receives the event itself; for a user message its `type` is `user.message`, and its `content` is a list holding a block of type `text`.

```bash
ant beta:sessions:events send \
  --session-id session_01JZCh78XvmxJjiXVy3oSi7K \
  --event '{type: user.message, content: [{type: text, text: "Summarize the benefits of type safety in one sentence."}]}'
```